# Incident write-up (example): the `www.` edit

**Scenario.** A note-taking product runs a live OAuth app for Sign in with Claude, a beta service. The app is open to all Claude users, and the organization isn't invoiced. An engineer edits the homepage in the Claude Console from `https://example.com` to `https://www.example.com`.

**Impact.** The edit saves immediately, and sign-in narrows to the app's test users.

**Cause.** Adding, removing, or altering the homepage's hostname on a live app restricts it to test users until Anthropic approves. A `www.` prefix counts, as does any other subdomain.

**What didn't help.** The engineer restored the old address. Reverting leaves the restriction in place.

**Why the team was surprised.** An earlier logo update had been milder. A new name, logo, or homepage, or a new redirect URI that the domain rules don't exempt, also sends a live app to review, but people can usually go on signing in. They see the homepage's hostname instead of the name and logo.

**Related risks noted.**

- Even a mild change ends in test-user-only access if Anthropic declines it or 14 days go by unapproved. Submitting another change doesn't restart that period.
- A proposed subdomain such as `claude.example.com` would cause the same limit, because the hostname must not contain or imitate `claude` or `anthropic`.

**Prevention.** For future apps, fix the homepage hostname and register every redirect URI before publishing. After launch, a new redirect URI has to be on a proven domain, meaning one whose control was shown by DNS record, apart from exempt cases such as `localhost`.